Treating AI as core infrastructure, both technical and organizational, is how founders in 2026 operate, and succeeding does not depend on a place in a Y Combinator cohort. Anthropic takes this position in the chapter "The startup lifecycle, rebooted for 2026," part of its guide "The Founder's Playbook: Building an AI-Native Startup," which is published on claude.com.